**Can I dump the token endpoint's response straight into the sandbox's credentials file?**

*It already has the access token and `expires_in`, so I figured copying it would do.*

No. That response also holds the refresh token, which a sandbox must never receive, and the file has its own shape. For an agent sandbox serving a Linked billing customer (Claude Platform OAuth, in beta), `credentials/customer.json` has three fields:

```json
{
  "type": "oauth_token",
  "access_token": "sk-ant-oat01-...",
  "expires_at": 1793635200
}
```

`type` is `"oauth_token"`, and `access_token` is the customer's token. `expires_at` is the moment of expiry in Unix seconds, whereas `expires_in` is a lifetime in seconds. Put the `credentials` folder next to the `configs` folder in the same configuration directory.